Sometimes the Claude Messages API itself ends a request, at its server timeout or earlier, when that request has Resumable Messages (beta) turned on. Whatever output came back should be handled as cut off. Resuming the turn is the next step, provided that `stop_details.resumption` has the type `available`. The response identifies this situation with the beta stop reason `server_timeout` in its `stop_reason` field.